The organization setup wizard in Claude for Government makes the same changes as the matching pages in the organization admin portal. It is a guided route through setup for organization owners rather than a separate set of settings. As an example, the product switches on the wizard's Products step can also be changed later from the portal's Config page.